Staring at an empty `.gitlab-ci.yml`, a junior DevOps engineer needs to decide which image and triggers to give a job that runs Claude. Claude Code for GitLab CI/CD (currently in beta) has a quick-setup job that settles those choices:

```yaml
stages:
  - ai

claude:
  stage: ai
  image: node:24-alpine3.21
  rules:
    - if: '$CI_PIPELINE_SOURCE == "web"'
    - if: '$CI_PIPELINE_SOURCE == "merge_request_event"'
  variables:
    GIT_STRATEGY: fetch
```

The job is called `claude`, belongs to the `ai` stage, uses the `node:24-alpine3.21` image and sets `GIT_STRATEGY` to `fetch`. Its two rules match pipelines whose source is `web` or `merge_request_event`. She can adjust them to fit how the job should be triggered: manual runs, merge request events, or web/API triggers when a comment contains `@claude`. The job is complete once she adds a `before_script` that installs Claude Code and a `script` that runs it.